Ingrid has taken over administration at a furniture retailer. She finds several bundles of access rules for Claude Code, one apparently renamed since it was made, and she wants to know what each was originally called.

The bundles are Claude Code agent proxy profiles: named, reusable bundles of access policy that administrators bind to parts of the organization. The Compliance API, at GET `/v1/compliance/activities`, records each one's creation in a `ccr_agent_proxy_profile_created` activity. An excerpt with sample names:

```json
{
  "type": "ccr_agent_proxy_profile_created",
  "profile_id": "capp_01HX...",
  "display_name": "Storefront team",
  "slug": "storefront-team"
}
```

`display_name` is the profile's name at creation time, which is the original Ingrid is after. `slug` is a URL-safe identifier that is unique within the organization. She uses `profile_id` to match the entry with other activities about the same profile, such as its bindings.